Before his company invests weeks in writing down procedures for AI agents, a technical architect named Sipho wants to know who is behind the format they'd use and whether it belongs to one vendor's product. He also has an idea for improving it and wonders where to raise that.

Agent Skills, the format in which a skill is a folder containing a `SKILL.md` file, was originally developed by Anthropic and then released as an open standard. A growing number of agent products have adopted it, and the standard is open to contributions from the broader ecosystem.

Sipho can bring his idea to the discussion on GitHub at https://github.com/agentskills/agentskills or on Discord at https://discord.gg/MKPE9g8aUy. For his evaluation, the Agent Skills Specification gives the complete format, and the Quickstart walks through creating a first skill.